A travel-journal app builds on Claude message threads. After a refusal, it resends the request to another model, and a "give me another version" button repeats that same resend. The first tap works. The second returns a 400 `invalid_request_error`:

```text
fallback_credit_token: has already been redeemed; retry without it
```

Each resend attaches the token from fallback credit, the beta on Claude Platform (header value `fallback-credit-2026-07-01`) that keeps a refused request's retry on another model from paying to cache the conversation twice. A token from a message thread works once, so the first tap used it up.

Mark the token as spent after its first redemption and build later variations without it. If the error still appears, the fix is the one that the message names: send the request again with the token removed.